**Is only the newest message sent to the model, with the history staying in our PostgreSQL? I'm sketching data flows for self-hosted Claude Managed Agents.**

More than the newest message goes out. In self-hosted Claude Managed Agents, where you run both the service and the sandboxes, your server (`cma-server`) does store each session's history in your own database. The model still runs at an inference provider: the Claude API by default, or a provider that you choose. Each time the agent needs the model, the server sends that provider the conversation so far, and this includes tool inputs and tool results. In your sketch, draw an outbound arrow from the server to the inference provider that carries the conversation up to that point on every model call.